**Hinting at Slack, GitHub, and Jira tools from Python**

To give a Python agent context about which kinds of tools it can find, state the categories in its system prompt. This helps in the Claude Agent SDK when tool search is withholding definitions until the agent searches for them. The sentence goes under the `"append"` key alongside the `claude_code` preset, so the preset text is kept, and the dictionary is passed as `system_prompt` to `ClaudeAgentOptions`:

```python
from claude_agent_sdk import ClaudeAgentOptions

options = ClaudeAgentOptions(
    system_prompt={
        "type": "preset",
        "preset": "claude_code",
        "append": "You can search for tools to interact with Slack, GitHub, and Jira.",
    }
)
```